**Why to report claude.ai connector failures promptly**

Reporting quickly matters when an MCP (Model Context Protocol) connector fails to connect or sign in on claude.ai, because the identifier tied to that attempt is only useful for a limited time. Anthropic relies on it to trace the specific failure within its own systems. That identifier is the reference ID starting with `ofid_`, which claude.ai shows in the error message and in the page URL.